The Claude Academy course "AI Fluency for pK-12 Train the Trainer" consists of 4 lessons and takes about 45 minutes to complete. It is listed under "Start here" in the Claude for K-12 collection. In that time, it equips pK–12 educators with a ready-to-run workshop kit for leading AI fluency training among their colleagues.